Worried that half-finished floor plans would be lost between messages, the developer of an interior-design assistant started writing code to copy the agent's files to object storage after every turn and restore them before the next.

On Kubernetes, Anthropic's `cma-sandboxes` Helm chart for Claude Managed Agents (beta) already keeps a session's working files. It provides session affinity, meaning that every message in a session goes to that session's sandbox. The sandbox's `/workspace` volume stays until the session ends.

The pod has a shorter life than the volume. After the session has been idle for 30 minutes (the default of `sandbox.idleTimeout`), its pod stops. When the customer returns and sends another message, the chart starts a pod on the same volume, and the plans saved under `/workspace` are there. That persistence lasts only as long as the session does.